The scan of her code is done, and Amara, a solo technical founder selling fleet-maintenance software, has a pile of problems in no particular order. She also hopes to sign larger companies soon.

For a founder at the Launch stage, the phase of turning early traction into repeatable growth, Anthropic's Founder's Playbook for building an AI-native startup advises feeding the findings of a Claude Code security and compliance scan to Claude. Claude then helps with two jobs. One is prioritizing the remediation work, meaning the fixes. The other is designing the controls, audit logging and access management that, the playbook says, enterprise buyers will ask for before they sign.

This handoff follows a pattern the playbook describes, in which each tool's outputs become inputs for the others. It also says to treat everything a security and compliance review surfaces as required remediation, not a suggestion.